**What do `jwks` and `poll_status` hold on a federation issuer?**

*I'm building a small dashboard from the Claude API's list of federation issuers. What's nested inside `jwks` and `poll_status`?*

The example response of the beta endpoint `GET /v1/organizations/federation_issuers` shows them like this:

```json
{
  "jwks": {
    "type": "discovery",
    "ca_cert_pem": "ca_cert_pem",
    "discovery_base": "discovery_base"
  },
  "poll_status": {
    "consecutive_failures": 0,
    "last_fetched_at": "2019-12-27T18:11:19.117Z",
    "next_poll_at": "2019-12-27T18:11:19.117Z"
  }
}
```

In that example, `jwks` has `type` `"discovery"` along with `ca_cert_pem` and `discovery_base`. The `poll_status` object carries a count, `consecutive_failures`, and two timestamps, `last_fetched_at` and `next_poll_at`. Your dashboard's requests need an OAuth access token with the `org:admin` scope, because List Federation Issuers does not accept Admin API keys.